The WorkOS integration docs hold the provider-specific guides for setting up single sign-on (SSO) with Claude Team plans, Enterprise plans and Claude Console organizations. WorkOS is Anthropic's provider for domain verification and SSO setup. Anthropic points to six of these guides, one per Identity Provider: Okta SAML, Entra ID SAML (formerly Azure AD), Google SAML, OneLogin SAML, JumpCloud SAML and Duo SAML. The Okta guide, for example, is at workos.com/docs/integrations/okta-saml.